**Q: Does the trailing slash matter in a bucket path prefix for Claude Tag? `/example-reports` vs `/example-reports/`.**

Yes, keep it. When you list a bucket's Cloud Storage XML API path under **Path prefixes** on a Google Cloud connection in Claude Tag's federated agent access, `/example-reports` without the slash also matches other buckets whose names start the same way, such as `example-reports-private`. Writing `/example-reports/` avoids that match.

The slash has one cost. The prefix `/example-reports/` doesn't cover a bulk delete, which is sent to `/example-reports?delete`. If Claude needs to remove several objects from that bucket, have it delete them one at a time.